Setting `budget_tokens` by hand is how extended thinking works on earlier Claude models. A developer arriving at Claude Fable 5 from one of those models meets a different arrangement: the model itself decides the amount of thinking, guided by the effort parameter, whose Claude API default for this model is `high`. Anthropic calls this mode adaptive thinking, and for Claude Fable 5 (`claude-fable-5`) it is always on.